Buried in a subtitling service's code is a hand-typed array of model names. It decides whether the agent may keep talking to editors while a long caption alignment job runs, and someone has to remember to edit it whenever the service adds a model.

The capability being gated is async tools on the Messages API, where the application answers a slow call with a `tool_result` block whose `status` is `"running"` and sends the outcome later. Only select models support it.

On the Claude API, the code can ask instead of relying on the array. It looks the model up in the Models API and reads `capabilities.async_tools.supported` before sending the Messages API request. If the model is supported, the alignment call can run async. Otherwise, the service returns an ordinary result after the job finishes.